Speed and nuance pull against each other when support tickets pass through several Claude classifiers in sequence. On the nuance side, separate prompts for each parent category can target its context, which can improve accuracy and the handling of customer requests. On the speed side, running more than one classifier can add latency. For this hierarchical classification approach, Anthropic recommends the fastest model, which is Haiku.